**I heard that one harmful diagnosis fails oncall-kit validation even with a great score. Is that true?**

That is correct. The Phase 3 gate in the `oncall-setup` skill of Anthropic's oncall-kit passes only when at least 70% of replayed diagnoses are graded correct (✅) or partially correct (⚠️) and zero are graded harmful (🚫). The skill has Claude present the percentage as a smoke test, not statistics, because with 5–10 held-out incidents one grade swings the result by about 14 points. It describes the per-incident review of every wrong (❌) or harmful grade, along with its proposed playbook diff, as the real content of the gate. The real quantitative gate, it says, is the later shadow period, when diagnoses post for review and evidence accumulates.